Whenever Omar asks an AI for experiment ideas on his zebrafish project, he gets advice that could apply to any lab. If he explains his methods at length the answers improve, but the next session starts from nothing.

AIs tend to give generic answers unless they have context about a person's work. "Give AI the context and goals it needs," a section of the Claude Academy course AI Fluency for Scientists (beta), shows what an AI needs to know to be helpful and how to make that context persist between sessions. By its end, Omar will have an AI that already knows his research, his methods and his goals, along with five experiments to try with it.